**Running a hook for one typed command or for all of them in Claude Code**

To have a Claude Code hook react to a single typed command, put that command's name in the matcher, the setting that decides when the hook fires. To react to all prompt-type commands, for instance when logging which ones users invoke, give the matcher no value. These rules apply to the `UserPromptExpansion` event, where the value being matched is the `command_name` input field.